**Would typing "please continue" get a paused Claude turn moving again on a message thread?**

The API rejects it. While a message thread (beta) turn is paused with `stop_reason: "pause_turn"`, no new `user` message is accepted. Send a continue request from the paused response's `id` with an empty list:

```json
"messages": [],
"thread": {"type": "continue", "previous_message_id": "<paused response id>"}
```

Should that return a 404 error, replay the full conversation, including the paused response, in a new create request. With the SDK thread helper, call `send()` with no messages (`Send()` in Go and C#, `send_message()` in Ruby), and the helper makes the request and replays on a 404. Requests that enable the Resumable Messages beta follow other steps after a `pause_turn` stop.